Twelve paralegals at a law firm have volunteered to try a contract-summary plugin before the rest of the firm sees it. The developer's first idea is to send each volunteer the files by hand.

A group installation setting in the Plugins API, which is for Claude Enterprise organizations only, handles this. An installation setting controls who can use an organization-owned plugin, and it can be set for one group. First find the volunteers' group ID. This call needs the `read:rbac_groups` scope:

```
GET /v1/organizations/rbac_groups
```

Then give the group its own setting, for example `auto_install`. This call needs `write:plugins`:

```
POST /v1/organizations/plugins/{plugin_id}/installation_settings/{target}
```

Here `{target}` is the group's ID, which starts with `rbac_group_`. Leave the organization-wide value at `not_available`. While it stays there, only the group's members get the plugin.